Each organization on Claude Managed Agents has an issuer URL of its own, so an authorization server can compare an incoming workload authorization grant (beta, by request) against the URLs it stored and accept nothing short of an exact match. The claim to compare is `iss`. Not all issuers work this way: some put many customers behind a single URL and separate them with another claim. For that reason, it's worth considering a match on that claim, `tenant`, as well.